Writes to credential files can be caught in a Claude Code hook script by matching file endings, as in `[[ "$file" =~ \.(env|secret|key|token)$ ]]`. The same goal can be described for an LLM-evaluated prompt hook with no regular expression:

```
"Verify not writing to credential files (.env, secrets, keys, tokens)"
```

Swapping the expression for the goal behind it is the pattern named "Regex → Intent" in "Migrating from Basic to Advanced Hooks", from the plugin-dev toolkit in anthropics/claude-plugins-official.